A developer at a car rental company planned to protect her prompt-review service by giving it a long, hard-to-guess URL. A colleague points out that anyone who learns the address could send it fake traffic.

Inference hooks, the Claude Enterprise feature that calls this kind of service, provide signatures for that purpose. Anthropic sends an HTTPS `POST` to the endpoint that the organization has configured for its AI security server, and the request body carries the conversation transcript. Each request is signed according to the [Standard Webhooks](https://www.standardwebhooks.com/) specification once the organization generates its signing secret. The server verifies that signature to confirm the request came from Anthropic, then evaluates the transcript and returns an allow or deny verdict. Signing depends on the secret, so generating it belongs in her setup steps.